How much harm an unexpected agent action can cause at a third-party service grows with the permissions of the key behind its requests. With Claude Managed Agents vaults (beta), which store end users' credentials for sessions, every action the key permits is available to the agent, even though the secret itself stays hidden behind a placeholder. Issue a key limited to what the agent needs before storing it as an `environment_variable` credential.